One key for the whole organization seemed tidy to the engineer at a translation bureau, until it failed to create the glossary-checking agent.

Hers is a service account key scoped to the organization. On the Claude API, the Anthropic Terraform provider can't manage Claude Managed Agents resources with an organization-scoped personal or service account key unless the provider block sets `workspace_id`:

```hcl
provider "anthropic" {
  organization_id = "00000000-0000-0000-0000-000000000000"
  workspace_id    = "wrkspc_00000000000000000000000"
}
```

The key then acts in the named workspace. If it can't use that workspace, the provider stops with an error.

Other limits remain. Such a key can't manage service accounts, workspace service accounts or federation resources, which need an `org:admin` token. It can manage workspaces only when its user or service account has the admin organization role.